**Losing the stale-session signal**

Detecting stale sessions in the long-horizon coding agent demo depends on a health-check signal that the issue-poller uses, and that signal disappears when two SSM parameters go unwritten: `/claude-code/session-id` and `/claude-code/current-issue`. The agent keeps working without them. According to LEARNINGS.md in `anthropics/riv2025-long-horizon-coding-agent-demo`, they were never written because none of the CDK-generated policies granted `ssm:PutParameter`, which caused a silent failure in `store_session_state_ssm()` inside `bedrock_entrypoint.py`.